**Picking the right starting method for an early answer in Rust**

Two Rust SDK methods produce a tool result for Claude, and only one suits a call whose work is still going on. The error helper, `error_result()`, switches on `is_error`, a field that the Messages API does not allow beside `status`. An async tools answer, sent straight away with the real outcome to follow in a second `tool_result`, depends on `status`. So begin with the ordinary method on the call and append the running status:

```rust
call.result("The tests have started.").status(ToolResultBlockParamStatus::Running)
```

That method is `call.result(...)`.